**Registering and reviewing OpenTelemetry destinations**

An organization that wants to add an OpenTelemetry destination registers it in the Claude API with a `POST` to `/v1/organizations/telemetry_destinations`, an operation named Create a Telemetry Destination. To see what has been registered, a `GET` on that same path lists the destinations with the newest at the top, and it can be limited to the ones covering particular workspaces. That read operation is List Telemetry Destinations.